Emeka, a backend engineer, has SSH connections to three machines in Claude Desktop, and sessions on one of them fail. He doesn't manage that machine, and his first message to the operations team, "it's broken again," got nowhere.

What the person who manages the remote machine needs is Claude Desktop's log zip file plus some context. Emeka opens **Help > Troubleshooting** and selects the show-logs item for his system, which on his Linux workstation is **Show Logs in File Manager**. Desktop saves the zip in his Downloads folder. He reviews the files before sharing them, since they can hold names and other details from his environment.

He then sends the zip and states which host failed and at what time. That note matters because the logs may not name the host.